**Measuring one full turn, from question to answer**

A travel company's product analyst, Yusuf, wants a single number for how long customers wait between asking the booking assistant something and getting its reply. The assistant runs on the Claude Agent SDK, and the tracing backend shows many spans (timed steps) per request. He is unsure which one covers the whole wait.

The span he needs is `claude_code.interaction`. It wraps one turn of the agent loop, starting when a prompt is received and ending when a response is produced. The finer spans sit beneath it as children: `claude_code.llm_request` for Claude API calls, `claude_code.tool` for tool invocations and `claude_code.hook` for hooks. A slow turn can be expanded to show which child consumed the time.

These OpenTelemetry spans require `CLAUDE_CODE_ENHANCED_TELEMETRY_BETA=1`, and hook spans additionally require `ENABLE_BETA_TRACING_DETAILED=1` and `BETA_TRACING_ENDPOINT`. Tracing is in beta, so names may change between releases.